**Q: Thinking of deleting test-split transcripts after each eval run so the analysis can't peek at them. Good hygiene?**

Keep them. In eval hill-climbing on a Claude app, every run writes a transcript for every case, train and test alike, to `vN/traces/<id>_rep<k>.json`. The report needs the test transcripts, and so do the before/after pairs, so removing them from disk takes away material that both depend on.

Your concern about leakage is handled at a different point. The train split holds the cases you study to decide on changes, and the test split is held out. The wall between them is enforced at hand-off: the Analyze step, which reads failures and proposes the next change, is passed only the train files.